The other side's lawyer has sent over their own draft of a supply agreement. Tom, in-house counsel at a furniture maker, needs to mark it up so that every edit is visible, and then send an email response. He wonders whether Claude can help in the two programs where he already does that work.

Anthropic's on-demand webinar "How legal teams can get started with Claude" covers this case under the topic "How Claude works in Word and Outlook." The workflow has two steps. First comes reviewing counterparty paper, meaning the document supplied by the other party, with tracked changes in Word. Second comes drafting the reply in Outlook.

Tom can see both steps in the 45-minute session, which is presented by Robert Mahari, Anthropic's Head of Claude for Legal.